An error message's last words are not always advice to follow. After rejecting a call from a `limited` cloud sandbox in the Claude Managed Agents beta, the Claude API may finish its message by mentioning a sandbox with full or unrestricted network access. The correct response is to send those calls from outside the sandbox. Opening the network would allow anything held in the sandbox to get out, which is the risk of the setting called `unrestricted` networking.